**Memo to a new teammate: shipping plugin versions through the Claude Plugins API**

Welcome aboard. You are taking over the job that calls Create a version, so here is the habit that matters most.

An error does not mean that nothing was saved. A `5xx`, a response that never arrives, or an error that might follow one of our own retries can all hide a successful write. The API accepts no `Idempotency-Key`, and a single version cannot be deleted, so we look before we act.

Looking starts before the upload. Read the plugin and write down its `latest_version_id`. Later, that ID tells you which versions are new since you began.

When the upload fails in one of those ways, list the plugin's versions and consider only the ones newer than the ID you saved. Should a run have skipped the recording, consider the versions created since the first attempt. If one of them is ours, meaning its `created_by` is an `api_actor` with our key's `api_key_id`, carry on with that version and upload nothing.

Send the upload again only when none of the newer versions is ours. Even then the resend is not perfectly safe: the first attempt may turn out to be stored, and the plugin then has two identical versions.

Leave a backoff delay between uploads, and keep a cap on how long the job goes on. The cap is ours to pick. Once the job reaches it, uploading stops and we contact support with the `request_id`.